Before a sales kickoff, an enablement manager had to refresh the competitor briefs that reps carry into calls. Her team kept these in Klue as battlecards. One rival was new, two had changed their messaging, and one had left the market, so she needed to add, revise and retire material.

Four tools in the Klue connector for Claude, listed in the Claude marketplace, deal with battlecards:

- `klue-cards_extract_battlecards` extracts battlecards.
- `klue-cards_create_battlecard` creates one.
- `klue-cards_update_battlecard` updates one.
- `klue-cards_delete_battlecards` deletes them.

Her kickoff list lines up with these operations: extract to review what exists, create for the new rival, update for the two that changed, and delete for the one that left. These battlecard tools are listed separately from the connector's tools for ordinary cards, such as `klue-cards_create_card`.